**One custom tool with a policy is the minimum**

An agent with five custom tools and no permission policy on any of them produces custom tool events that lack a field your handler may read. In the Claude Managed Agents beta on Amazon Bedrock, the requirement is that at least one custom tool sets `permission_policy`. Without that, the `agent.custom_tool_use` events omit the field, which is named `evaluated_permission`. It is written `EvaluatedPermission` in the C# and Go SDKs and `evaluatedPermission` in the Java and PHP SDKs.